**Architecture Decision Record: Language and Loop for a Calendar Assistant on the Claude Messages API**

**Status.** Accepted.

**Requirements.** The assistant answers scheduling questions with two kinds of tools: functions we write ourselves, and tools already exposed by an MCP server that fronts our calendar system. Replies must stream to the chat window. The team can ship in Go or Rust.

**Background.** A custom-tool agent needs an agentic loop: call the API, notice that Claude requested a tool, run it, return the result, and repeat. The Claude SDK tool runner, a beta feature, performs that cycle once we supply the tool functions, and it stops when Claude makes no further tool calls. Anthropic recommends it over a hand-written loop and makes it the default for custom-tool agents on the Messages API. The exceptions are agents that need human-in-the-loop approval, custom logging, conditional execution, or async tools. The calendar assistant needs none of these.

**Options.**

- *Rust.* The Rust SDK has no tool runner, so a custom-tool agent there uses the manual agentic loop.
- *Go.* Go is one of seven SDKs that ship the runner, alongside Python, TypeScript, Java, Ruby, PHP, and C#. Those same seven convert an MCP server's tools into runner tools, so we write no bridge code for the calendar server.

**Streaming.** An early draft assumed that streamed replies would force a manual loop in either language. That was wrong, because the tool runner supports streaming.

**Decision.** Build in Go on the tool runner, using the SDK's MCP conversion for the calendar tools.

**Revisit if.** Product asks for a person to approve each booking. The manual loop is the recommended design for that requirement.